Seeing Claude traffic side by side with everything else a team monitors is the purpose of one of Anthropic's beta features for API customers. A team can watch its Messages API requests and its Claude Managed Agents sessions in its own observability platform, alongside its other systems. The feature that makes this possible is OpenTelemetry export, announced on October 14, 2026.